**`wakeup_source` and `scheduled_for`**

`wakeup_source` is a field on the `started` frame of `command_lifecycle` for a scheduled wakeup or task, added to the Claude Agent SDK for TypeScript in version 0.3.307. `scheduled_for`, from the same version, is added for a wakeup. The two fields let a host tell which one fired. Their capability is named `lifecycle_wakeup_source_v1`.